**Pull request description: clean up the Claude Managed Agents integration (PHP)**

This change touches two parts of our PHP service: how the Anthropic client gets its credentials, and when the Managed Agents agent is created. An agent is the persistent object holding the assistant's configuration, and a session is one run that references it.

**Credentials.** The client was constructed with a key written into the file. It now reads:

```php
use Anthropic\Client;

$client = new Client();
```

With no arguments, the client resolves credentials from `ANTHROPIC_API_KEY`, from `ANTHROPIC_AUTH_TOKEN`, or from a profile made with `ant auth login`. Each developer can use any of the three locally. We have no case that forces a specific key to be injected, which is the only reason to write `new Client(apiKey: 'your-api-key')`.

**Agent creation.** The ticket controller called `$client->beta->agents->create` on every incoming request. Since agents persist, each request left one more agent behind. The call now lives in a setup script that runs once and saves the returned ID. The controller loads the saved IDs and only starts sessions:

```php
$session = $client->beta->sessions->create(
    agent: $storedAgentId,
    environmentID: $storedEnvironmentId,
    asyncTools: ['type' => 'enabled'],
    title: 'Ticket triage',
);
```

**Follow-up.** Creating agents and environments from PHP is meant for programmatic provisioning, and in production it belongs in setup, where this change puts it. Anthropic's recommended route is version-controlled definition files synced with `ant apply`, which we can adopt in a later change without altering the controller.